The Anthropic Verification Portal, once AWS opens it during Amazon Bedrock setup of zero data retention (ZDR) for end customers, gives an admin 10 minutes to link the AWS account in that browser. The admin must be someone who can accept the terms. Missing the window means going back to AWS and requesting access again. A link built through the AWS CLI, for an admin who is someone else, works for an hour. Given both limits, hold the access request until the admin is ready.